**From weeks of elicitation to hours**

Eliciting and refining an idea has traditionally been a multi-week cycle, and Anthropic's AI-native SDLC playbook expects that span to shrink to hours. A team checks this by measuring how long it takes between the first conversation about an idea and the commit of its `intent.md` proto-spec. The intent home's Git history, with its authors and timestamps, supplies the data. The playbook uses this elapsed time as the leading indicator for capturing intent.